**EFS: when is a customer-owned bucket and key the right call?**

We serve other companies through our platform and use Enterprise Frontier Safeguards (EFS) on Claude Platform. What should make me set a customer up with their own bucket and key?

**Answer:** Two customer needs point to that arrangement. One is that the customer has to keep safety data inside their own cloud account, which a bucket they hold in Amazon S3 or Google Cloud Storage gives them. The other is that the customer has to be able to revoke their key. In EFS, the party holding a key is the one able to revoke it for the traffic that uses it, so a customer who needs that control should hold the key.